Midway through a chat, a freight-quoting assistant learns that a new carrier has joined, with a rate lookup nobody declared at the start. Changing `tools` can fail the prefix check on models with preserved thinking, invalidating later thinking.

The Claude API lets the app define the tool in an appended system message, sent with the beta header `inline-tools-2026-09-15`:

```json
{
  "role": "system",
  "content": [
    {
      "type": "tool_addition",
      "tool": {
        "type": "tool_definition",
        "definition": {
          "name": "get_carrier_rate",
          "description": "Get a carrier's rate for a route.",
          "input_schema": {
            "type": "object",
            "properties": { "route": { "type": "string" } },
            "required": ["route"]
          }
        }
      }
    }
  ]
}
```

A tool whose schema has changed is handled with the same block. Some platforms don't take that header. There, the app adds the newly discovered tool to the end of `tools` with `defer_loading: true`, which isn't a change, and offers it by name under the beta header `mid-conversation-tool-changes-2026-07-01`.